**Glossary: input names in Claude's browser use tool**

The browser use tool is a client toolset in the Claude API. One `browser_toolset_20260801` entry in `tools` declares its member tools, and your own code, called the executor, runs each call in a browser you operate. The tool isn't currently available in Claude Managed Agents. This glossary covers inputs that are easy to misread.

**`depth`** (on `read_page`). It caps how deep the accessibility tree is read. The minimum is 1 and the default is 15.

**`document_ids`** and **`paths`** (on `file_upload`). These are the two file sources: documents your application has staged, and files on the executor's filesystem. A call may carry both but needs at least one, along with a `RefTarget` (an element reference) for the file-input element. The member ships disabled and should stay off unless you need it.

**`duration`** (on `hold_key` and `wait`). It is measured in seconds, from 0 to 30.

**`region`** (on `zoom`). It holds four viewport-pixel values ordered `[x0, y0, x1, y1]`. The executor crops that area, upscales it, and returns an `image`, which helps when text or controls are too small in a `screenshot`.

**`repeat`** (on `key`). It runs from 1 to 100 and defaults to 1.

**`scroll_amount`** (on `scroll`). It counts scroll-wheel notches, from 1 to 10, and defaults to 3.

**`text`**. Its meaning depends on the member. `type` enters it literally at the current focus, `key` and `hold_key` read it as key names, and `javascript_exec`, which is disabled by default, runs it as JavaScript.

The API states the numeric bounds to Claude without enforcing them, so the executor should check each value, including coordinates against its viewport.